**I assumed the Bottom Line in the executive-briefing template is a single headline sentence and the advice waits until later. Is that correct?**

No. In the one-page template of the executive-briefing skill in Anthropic's claude-agent-sdk-demos repository, the Bottom Line runs 2-3 sentences and covers both what the audience needs to know and what to do about it. Its placeholder reads:

```
[2-3 sentences: What they need to know and what to do about it]
```

The next two parts of the page have their own jobs. Key Findings are bullets, each with a data point where one is available. Implications state what those findings mean for the company or team, under the lead-in "What this means for [Company/Team]:".